`deployment_run.started`, `deployment_run.succeeded` and `deployment_run.failed` come only from scheduled runs of a Claude Managed Agents deployment (webhooks in beta); manual runs emit none of them. Success means the run created its session, and failure means it created none. The outcome event repeats the `data.id` of the start event, which is the run ID. Fetching the deployment run yields its `session_id` after success or the error details after failure, and session events let you follow the session's work.